Chef-owner Ingrid runs a restaurant group and keeps recipes and costing instructions in Claude. Line cooks should be able to ask questions against the material, but only her sous-chef should change it.

Shared classic projects on Claude's Team and Enterprise plans have two permission levels, chosen in the project's "Share" window. "Can view" lets members see the project's contents, knowledge and instructions and chat within it, but not edit it, which suits the cooks. "Can edit" lets members modify instructions and knowledge, update member settings and actively contribute, which suits the sous-chef. On Enterprise plans, "Can edit" also allows adding project tags. Tag names and values are visible to all users in the organization, so sensitive information should be kept out of them. Project sharing must be enabled by the organization's admins.